**One config in my Claude latency comparison scored a hair under the quality bar, another a hair over. Drop the first, keep the second?**

Not yet, if both are within the noise of the bar. In a measured latency search on an eval, the quality test cuts both ways. A configuration (one combination of model, effort and thinking) whose point estimate lies within the noise of the bar gets another pass over the tasks before you call it a pass or a fail, whichever side it landed on. The noise is the quality gap between two side-by-side runs of your current setup. If a configuration is still inside the noise after the extra pass, report it as undecided.